Client-side tools and server-side tools differ in how the Claude API bills them. A request that uses client-side tools is priced like any other request: you pay for all input tokens sent to the model, including the tokens in the `tools` parameter, and for the output tokens generated. Server-side tools carry those same token costs and can add charges based on their specific usage. Web search is one example, since it charges for each search performed.